Fiona Fung's Code with Claude session "Running an AI-native engineering org" is built on one premise about agentic coding adoption. Once agentic coding moves from a tool that individuals use to the default across an entire organization, the session argues, the tool itself stops being the difficult piece, and the organization's processes become the hard part. Fung is Leader for Engineering and Product for Claude Code and Cowork.